An easily guessed passphrase will not keep MCP Inspector v2's encrypted secrets file safe once someone has a copy of it. The attacker can try candidates offline at high speed, so a high-entropy key is required for the encryption to matter. The speed comes from a design choice: the Inspector derives the key again for each save, and so it sets a low cost for its key-stretching function, scrypt.